# Questions users ask about browsing with Claude

These answers apply to Claude Team and Enterprise plans and cover the built-in browser (part of the Claude desktop app) and the Claude in Chrome extension.

**Does a web task use as much of my usage as a chat?**
It uses more. Web tasks consume more usage than regular chats, whichever of the two browsers Claude uses.

**Will Claude ask before acting on a site?**
That depends on the approval mode, and both browsers behave alike. Manual has Claude ask before its first action on a site, unless you already allowed it. Auto runs automated safety checks before most actions. Some high-risk sites are blocked. If your message box shows **Chat** and **Cowork** (legacy), the modes read **Manually approve** and **Automatically approve**.

**Can the safety checks see my screen content?**
They can see the latest screenshot, and Anthropic can retain a copy in its record of the check. Each browser is designed to hide some sensitive entries, such as passwords and credit card information, but detection won't catch everything.

**Can sites open already signed in?**
In the built-in browser, cookie import does this by bringing cookies and site data from another browser on your computer. It is on by default on Team and Enterprise plans. In organizations that have enabled HIPAA, it stays off until an owner turns it on.

**Why is there no import option?**
When your organization has cookie import off, the option is hidden and the desktop app refuses imports. Signing in to sites directly still works, and anything imported earlier remains until you clear your browsing data or it expires.